The metrics graphs for an aquarium-supplies chatbot went flat right after a Helm upgrade, although the agents themselves keep answering. Prometheus runs in a namespace called `monitoring`.

The upgrade had enabled the egress gateway, the `cma-egress` proxy of self-hosted Claude Managed Agents on Kubernetes. The server chart adds a network policy along with it, and that policy closes port 9464, where the metrics are scraped. The fix depends on one other value in `cma-server-values.yaml`.

If `egressGateway.ownAPIPortPolicy` isn't set to `true`, name the namespace that Prometheus runs in, merging these lines into any existing `server` block:

```yaml
server:
  telemetry:
    prometheus:
      scraper:
        namespace: monitoring
```

If `egressGateway.ownAPIPortPolicy` is `true`, which keeps your own limit on API port 8400, leave `scraper.namespace` alone. Allow the scraper on port 9464 in your own network policies instead.